After a regional conference, an event organizer has a finished feedback questionnaire. He needs a link to send to attendees, then a way to see how many people answered, what they wrote and what the overall picture is. He would like to do this from Claude.

Four tools in the SurveyMonkey plugin for Claude cover collecting and analyzing responses:

```
create_weblink_collector
get_response_count
get_responses
get_response_summary
```

By their names, they follow the order of his work. `create_weblink_collector` belongs to the collecting step, where responses come in by web link. `get_response_count` concerns the number of responses, `get_responses` the responses themselves and `get_response_summary` a summary of them. The plugin's listing in the Claude marketplace says users can "analyze responses, and uncover trends in SurveyMonkey—right from Claude." He adds the plugin through "Add to Claude" at claude.com/marketplace/plugins/surveymonkey.